**If I leave the action out of a hookify rule, it just warns and lets the command run, doesn't it?**

Yes. A rule in the hookify plugin has two possible actions, `warn` and `block`, and `warn` is the default. With `warn`, the rule's message is shown but the operation is allowed. With `block`, the operation is prevented. A rule that should prevent an operation needs `action: block` in its frontmatter:

```markdown
---
name: block-dangerous-rm
enabled: true
event: bash
pattern: rm\s+-rf
action: block
---
```

The `/hookify` command file has Claude ask which of the two the user wants for each selected behavior, with the options "Just warn" and "Block operation".